Claude Opus 4.8 has recommended prompt language for code review when the goal is coverage, meaning that as many real bugs as possible get reported. The text asks the model to include uncertain and low-severity issues and to leave filtering to a later step:

```text
Report every issue you find, including ones you are uncertain about or consider low-severity. Do not filter for importance or confidence at this stage - a separate verification step will do that.
```

It is useful because Claude Opus 4.8 might otherwise omit findings that fall below a bar stated in the review prompt.